**Where `await` goes: paged lists and streams in the Anthropic C# SDK**

Results from the Claude API sometimes arrive in pieces, and the Anthropic C# SDK gives each case a distinct asynchronous shape. In the code below, `client` is an `AnthropicClient`.

*Paged lists.* A method such as `client.Messages.Batches.List` returns one page of a longer list. You can consume every item across all pages, which is called auto-pagination, or step through pages yourself, which is called manual pagination.

Auto-pagination needs two awaits. The first obtains the initial page. The second is `await foreach`, used because `Paginate()` returns an `IAsyncEnumerable` that requests more pages as they are needed. Here `parameters` holds the list request's parameters:

```csharp
var page = await client.Messages.Batches.List(parameters);
await foreach (var item in page.Paginate())
{
    Console.WriteLine(item);
}
```

Manual pagination mixes awaited and plain members. `Items` is a property read with an ordinary `foreach`, `HasNext()` takes no `await`, and `Next()` is awaited since it requests the following page:

```csharp
var page = await client.Messages.Batches.List();
while (true)
{
    foreach (var item in page.Items)
    {
        Console.WriteLine(item);
    }
    if (!page.HasNext())
    {
        break;
    }
    page = await page.Next();
}
```

*Streams.* Streaming methods, whose names end in `Streaming` (for example `client.Messages.CreateStreaming`), also return `IAsyncEnumerable` and are read with `await foreach`. A stream has a waiting limit of its own. Once it has begun, 5 minutes without data makes it fail by default. That limit is `StreamIdleTimeout`, a separate option from `Timeout`, which sets the request timeout. Assigning `Timeout.InfiniteTimeSpan` to `StreamIdleTimeout` lets a started stream stay silent with no limit.